A `SKILL.md` file with malformed YAML frontmatter used to fail silently in Claude Code. Release 2.1.186, dated June 22, 2026, made Claude Code load the skill's body anyway, with empty metadata. Skill authors also got a choice of naming style in that release. Kebab-case, snake_case and camelCase spellings were all accepted for these frontmatter keys: `display-name`, `default-enabled`, `fallback` and `metadata.*`.